**Q: Which file in Anthropic's clinical trial protocol skill covers stored specimens, study roles and safety oversight? And can I treat its output as approved?**

That guidance is in the Step 4 reference file, `04-protocol-operations.md`, of the clinical-trial-protocol skill in the anthropics/healthcare GitHub repository. It tells Claude to draft three subsections with these target lengths:

- Section 10.4, "Future Use of Stored Specimens and Data" (30 lines)
- Section 10.5, "Key Roles and Study Governance" (40 lines)
- Section 10.6, "Safety Oversight" (50 lines)

You cannot treat the output as approved. The skill's protocols are preliminary only, and they do not constitute a determination or approval by the FDA or by an institutional review board (IRB).